**Code review: Claude apps gateway rollout behind an existing ingress**

The change under review deploys a Claude apps gateway, the self-hosted sign-in service for Claude Code, behind the team's TLS-terminating ingress. It contains this config, a fingerprint command, and an onboarding note.

```yaml
listen:
  host: 0.0.0.0
  port: 8080
  public_url: http://localhost:8080
```

```bash
openssl x509 -noout -fingerprint -sha256 -in cert.pem
```

```text
Onboarding: request an API key, then run /login.
```

**Comment 1, the `listen` block.** Running the binary directly with `claude gateway --config gateway.yaml` and skipping Docker Compose is fine when a TLS-terminating ingress exists. In that setup `public_url` should be the ingress origin, and `listen` should bind to a loopback or cluster-internal address:

```yaml
listen:
  host: 127.0.0.1
  port: 8080
  public_url: https://claude-gateway.internal.example.com
```

**Comment 2, the fingerprint.** The `/login` prompt shows the first 16 characters of the SHA-256 fingerprint as lowercase hexadecimal without colons. Produce the full value in that form, and publish it alongside the gateway URL so developers can compare:

```bash
openssl x509 -noout -fingerprint -sha256 -in cert.pem | cut -d= -f2 | tr -d : | tr 'A-F' 'a-f'
```

**Comment 3, the proxy.** Our laptops set `HTTPS_PROXY`. The Claude Code CLI pins the gateway's TLS leaf certificate per hostname on first connect and verifies the pin at sign-in, on silent refreshes, and on managed-settings fetches, while inference requests get standard TLS validation only. Proxied requests skip the pin check, so add the gateway host to `NO_PROXY`.

**Comment 4, the onboarding note.** Drop the API key step. Developers connect with one browser sign-in using their corporate work account, and they need no API key, claude.ai account, or subscription. The gateway sends model requests with the organization's upstream credential.